**Do skills work without any tools?**

*I set up an Agent Skill in the container of my Messages API request in Go and left `Tools` empty, figuring the skill is self-contained. Also, is there a special call for fetching what it makes?*

An empty tool list isn't enough, because Agent Skills need a code execution tool in the request. Using the Anthropic Go SDK, add one like this:

```go
Tools: []anthropic.ToolUnionParam{
    {OfCodeExecutionTool20260521: &anthropic.CodeExecutionTool20260521Param{}},
},
```

That tool is non-beta and runs on `client.Messages.New`. Files that a skill generates are read like any other code execution output. Walk the result blocks in `response.Content`, collect each `FileID` from `b.Content.Content`, and download every file with `client.Files.Download(ctx, id, anthropic.FileDownloadParams{})`.